**Surely `client.beta().messages()` sends the right beta headers for me? I'm turning on compaction in Rust.**

It doesn't work that way. In Anthropic's Rust SDK (itself in beta), setting a beta field doesn't add that feature's header, so you request it with `add_beta()`. The header value for compaction is `compact-2026-01-12`, and it belongs on the same params as the `context_management` setting:

```rust
use anthropic::types::beta::messages::{
    BetaCompact20260112Edit, BetaContextManagementConfig, BetaMessageParam, MessageCreateParams,
};

let params = MessageCreateParams::new("claude-opus-5-6", [BetaMessageParam::user("Plan my week")], 16000)
    .add_beta("compact-2026-01-12")
    .context_management(BetaContextManagementConfig::new().add_edit(BetaCompact20260112Edit::new()));
let message = client.beta().messages().create(&params).await?;
```

Compaction takes both calls: `.context_management(...)` configures the feature, and `.add_beta("compact-2026-01-12")` supplies its header.